A systems integrator at a machine builder is mapping how engineering data moves between the skills her company has installed. One skill produces design alternatives and another writes up the comparison, and she wants to know what passes between them.

In Anthropic's claude-for-manufacturing plugin, kept in the GitHub repository anthropics/claude-plugins-official, that join is the variant manifest. It is a handoff contract, meaning a file that defines the shape one skill emits and another consumes. The `design-space-explore` skill emits it and the `trade-study-report` skill consumes it. The contract is at version 4.

Her diagram should leave the pair outside the plugin's numbered chains, because the variant manifest belongs to no chain. The relationship is still a familiar one: it is the same producer-consumer arrangement that `breakdown-diagnosis` has with `daily-production-report` in Chain 4.